**When the server's clock runs seven minutes slow**

Suppose the clock of an AI security server lags by seven minutes. A freshly signed Inference hooks request then appears to come from the future, and the server has to refuse it, since the limit of 5 minutes holds in both directions. A gap past that limit has two explanations: the clocks disagree, or someone replayed the request. The value being compared is Unix time in seconds, sent as a decimal string in `webhook-timestamp`; Python code can hold the limit as `TOLERANCE_SECONDS = 300`. Only Claude Enterprise organizations can use Inference hooks to have such a server allow or deny requests.